**Q: I keep starting Cowork tasks that all belong to the same client, and it's getting messy. Is there a way to keep them together, and will I see that grouping on my other devices?**

Yes, use a project. In Claude Cowork, a project is a dedicated workspace for related tasks, with its own files, context, instructions, and memory. Classic projects, the kind described here, behave identically in Cowork and in Claude.

A new project that you create in Cowork is saved to your Claude account, so you can continue with it from another device. One exception applies to Team and Enterprise plans that don't have Chat and Cowork unified (the setting that combines chat and Cowork): there, a project built from an existing folder remains on that computer and isn't saved to your account.